An organization that wants per-user reports on engagement, usage and cost delivered through code, covering Claude Code along with other Claude surfaces, needs to be on the Enterprise plan. The Teams plan doesn't offer this access, although its Admins and Owners can view the Claude Code analytics dashboard and export contribution data as CSV. The Enterprise interface that returns these reports is the Claude Enterprise Analytics API.